**Ruby `BaseTool`: are required fields enforced for me?**

*The schema marks `path` as required, so I assumed the Claude SDK would refuse input without it.*

It won't. A Ruby `BaseTool` subclass generates the schema for the tool runner (beta), but it lets input with a missing required field through. Tools defined with Java's annotated classes or Go's struct tags have the same gap.

This becomes a real risk once `eager_input_streaming` is on, because the API then streams the tool's input without validating it, and the input may be invalid or cut short. You have two choices for such a tool: check the fields yourself inside `run` before doing any work, or keep `eager_input_streaming` off for that particular tool.